The model setting in Claude Code selects which set of frozen weights handles a request. Weights are the numbers fixed during training that hold what a model knows, so this choice sets the overall capability range available. The setting also determines what each output token costs. It does not determine how many tokens are generated. As Lydia Hallie's July 7, 2026 article on claude.com explains, that count can vary a lot for the same prompt, depending on how much work Claude decides to do.